A `system.message` event in Claude Managed Agents carries content that applies to the accompanying turn and to all subsequent turns of the session. Its uses are mid-session changes that should shape behavior going forward: a different persona, revised constraints, or context fetched at runtime, such as the user's current timezone. The event appends to the session's system context, and it is accepted only when the agent's primary model supports it.